**The Claude apps gateway's denial events have no email in them, and one didn't even have an IP. Is our logging broken?**

No. When the gateway emits an `auth.denied` or `access.denied` audit event, no user identity exists yet. Both events carry the reason and the client IP instead, and `auth.denied` adds the request path.

Two `access.denied` reasons alter the contents. With `xff_unparseable`, the event also includes the `X-Forwarded-For` entry that the gateway couldn't read. With `client_ip_unknown`, the client IP is absent, because the connection had no peer address while an `access_control` list was set. That second reason explains a record with no IP.